Teachers at a music school name their handouts freely: `Scales & Arpeggios.md`, `Étude #4.md`, `Theory.md` and also `theory.md`. A developer collects them into a practice-coach plugin, and the Claude Enterprise Plugins API rejects the upload.

Paths may use only letters, digits, spaces and `_ . - / ( ) ,`, which excludes `&` and `#`. The two theory files collide, because paths cannot differ only in letter case, Unicode normalization, or trailing dots and spaces.

A renaming pass should enforce the remaining path rules too:

- Paths are relative and contain no `..`.
- A path is at most 472 characters.
- A path is at most 12 levels deep, with the file name counted as a level.
- A top-level folder that wraps the archive counts toward both length and depth.
- A file name is at most 255 characters.